**Self-test: four multiple-choice items on the Anthropic Python SDK**

**Item 1.** Which outcome of a Claude API call is absent from the list of failures that the `anthropic` package retries automatically?
(a) HTTP 409 (b) HTTP 503 (c) HTTP 400 (d) a connection error

**Item 2.** Which line is preferred for authenticating during local development?
(a) `anthropic.Anthropic(api_key="your-api-key")` (b) `anthropic.Anthropic()`

**Item 3.** A project was written when `anthropic` was still built on `httpx`. What helps move it to version 1.0 or later?
(a) the `/claude-api upgrade python` command (b) the v1 migration guide (c) either

**Item 4.** Which argument receives `DefaultAioHttpClient()`?
(a) `default_headers` (b) `http_client` (c) `timeout`

**Answers**

1. (c). The automatic list is connection errors, 408, 409, 429 and all statuses of 500 or higher, which includes 503. Retries are spaced by exponential backoff, where each pause is longer than the one before.

2. (b). The client called without arguments finds its credentials in the environment, and keys should not be hardcoded. Option (a) is valid, but `api_key` is reserved for cases where one specific key has to be injected.

3. (c). Both cover existing `httpx`-era code. The guide is the `MIGRATION.md` file in the anthropics/anthropic-sdk-python repository on GitHub.

4. (b). Passing it as `http_client` moves the async client onto the aiohttp backend, which needs `anthropic[aiohttp]` installed:

```python
from anthropic import AsyncAnthropic, DefaultAioHttpClient

async with AsyncAnthropic(http_client=DefaultAioHttpClient()) as client:
    ...
```